**Q: I'm putting together a participant panel with the Zoom Video SDK on Linux and would love to react when someone's video, audio or screen share status changes. What do I hook into?**

Implement four methods of `IZoomVideoSDKDelegate`, the SDK's event callback interface. As the Linux API reference in the partner-built Zoom plugin lists them, `onUserVideoStatusChanged` receives an `IZoomVideoSDKVideoHelper*` and a user list. Audio has two callbacks, `onUserAudioStatusChanged` and `onUserActiveAudioChanged`, and each gets an `IZoomVideoSDKAudioHelper*` with a user list. Sharing is shaped differently: `onUserShareStatusChanged` passes the share helper, a single user and an `IZoomVideoSDKShareAction*`.

```cpp
virtual void onUserVideoStatusChanged(IZoomVideoSDKVideoHelper* pVideoHelper,
                                     IVideoSDKVector<IZoomVideoSDKUser*>* userList) = 0;
virtual void onUserAudioStatusChanged(IZoomVideoSDKAudioHelper* pAudioHelper,
                                     IVideoSDKVector<IZoomVideoSDKUser*>* userList) = 0;
virtual void onUserActiveAudioChanged(IZoomVideoSDKAudioHelper* pAudioHelper,
                                     IVideoSDKVector<IZoomVideoSDKUser*>* list) = 0;
virtual void onUserShareStatusChanged(IZoomVideoSDKShareHelper* pShareHelper,
                                     IZoomVideoSDKUser* pUser,
                                     IZoomVideoSDKShareAction* pShareAction) = 0;
```